**Which checks does /explore-data run on every column, whatever its type?**

Four checks apply to all columns under the /explore-data skill in the data plugin of anthropics/knowledge-work-plugins. Claude reports the null count and the null rate. It reports the distinct count and the cardinality ratio, which is distinct values divided by total. It lists the most common values, the top 5-10, with their frequencies. It also lists the least common values, the bottom 5, because those help to spot anomalies. Numeric, string, date and boolean columns then get further checks specific to their type.